The first task in moving from another Anthropic organization to Claude access through Google Cloud is to create a new organization by following the account setup steps. No conversion path exists for the organization you have now, even if it's the one that serves your direct Claude API traffic. For that reason, adopting Claude Models on Google Cloud (Anthropic managed) is planned as a cutover from the old organization to the new one.